**Q: We're on the Team plan and want Claude quiet in Slack channels for a week. What will people see if they tag it?**

Switch off **Respond in channels**, found at the top of the **General** tab under **Claude's access > Channels > Slack** in Claude Tag admin settings. Claude Tag is what lets `@Claude` run in your Slack workspaces, and on the Team plan this one switch covers the channels of every connected workspace. While it's off, anyone who @-mentions Claude in a channel gets "Claude is disabled in this channel" back.

It doesn't silence Claude everywhere. Members who have connected a Claude account can still talk to Claude in one-to-one direct messages during that time.